Omar noticed something odd in a project with a top-level `src/app.ts` and a vendored copy at `vendor/pkg/src/lib.js`. With `Edit(src/**)` in Claude Code's allow list, changes to the vendored file still needed approval. When he moved the same text into the ask list, it applied to both files.

This is how Claude Code treats a relative pattern with one directory before `/**`: it matches deeper in deny and ask rules than in allow rules.

| `Edit(src/**)` used as | `src/app.ts` | `vendor/pkg/src/lib.js` |
| :- | :- | :- |
| allow rule | matches | no match |
| deny or ask rule | matches | matches |

As an allow rule, it covers only `<cwd>/src` and the files under it, where `<cwd>` is the current directory. As a deny or ask rule, it catches a directory named `src` at any depth below the current directory. To allow nested copies too, Omar can write `Edit(**/src/**)`.